**Q: Where does the connector research end up, and do I get a new file every time?**

In the Claude for Manufacturing plugin, the `custom-connector` skill saves one connection plan at `connector-output/connection-plan.html`, and each run saves over the last run's file. For every system, the plan holds the tier decision record, which lists each rung of the access ladder with the call that checked it, or "not checked" and why. It also holds what was ruled out, the sources and the proposed field mapping. Claude is told to name the path in its reply. When there is no way to write a file, the plan is printed in the reply below the comparison of manual, export and API.